**Payment method changes in the compliance activity feed**

An organization can change its default payment method, and it can remove one that it had saved. Anthropic's Compliance API treats these as separate events in the list served by `GET /v1/compliance/activities`. An update to the default payment method is logged with the type `payment_method_updated`. Taking a saved payment method off the organization is logged under a different type, `payment_method_removed`, so code that follows both events has to check for both names.